**Code review: permission notes for a skill release script on Claude Models on Google Cloud (Anthropic managed)**

A pull request for a release script included this list of routes and the Google Cloud IAM permission the author expected each to need:

```
POST   /v1/skills                                 skills.create
POST   /v1/skills/{skill_id}/versions             skills.create
DELETE /v1/skills/{skill_id}/versions/{version}   skills.delete
GET    /v1/skills/{skill_id}/versions             skills.list
DELETE /v1/skills/{skill_id}                      skills.delete
```

**Lines 1 and 5 are correct.** `skills.create` authorizes only `POST /v1/skills`, and `skills.delete` authorizes only `DELETE /v1/skills/{skill_id}`.

**Lines 2 and 3 are wrong.** On Claude Models on Google Cloud (Anthropic managed), both adding and removing a skill version need `skills.update`. The HTTP method does not determine the verb in the permission name.

**Line 4 is wrong.** Listing a skill's versions falls under `skills.get`, together with `GET /v1/skills/{skill_id}`, `GET /v1/skills/{skill_id}/versions/{version}` and `GET /v1/skills/{skill_id}/versions/{version}/content`. The `skills.list` permission covers `GET /v1/skills`.

**Role impact.** `skills.create`, `skills.update` and `skills.delete` are held by Admin and User, while `skills.get` and `skills.list` are held by those two and by Viewer. The script writes, so it needs `roles/claude.user`.

The author proposed `roles/claude.admin` to be safe, which the reviewer declined. The predefined roles nest: Claude Viewer sits inside Claude User, which sits inside Claude Admin. What Admin adds is the set of permissions checked on the Anthropic organization, such as `externalKeys.*` and `usageAnalytics.list`, and none of the script's five routes needs them.